**One tool for both the model and its code**

Opening a tool to code execution does not mean giving up direct calls from the model. A single tool on the Claude API can serve both paths: the model invokes it itself, and code that Claude writes in the code execution environment invokes it too, provided the tool is safe to run programmatically or repeatedly. The Claude Cookbook tutorial on Programmatic Tool Calling (November 24, 2025), which uses the beta messages API, gets this by naming both callers in the tool definition:

```python
["direct", "code_execution_20250825"]
```

That list is the value of the `allowed_callers` field.